The checklist in Claude Tag, which is Claude working in Slack channels, is what a longer task gets in place of an immediate answer. Questions and one-off requests receive a direct reply. After acknowledging a longer task, Claude may go quiet in the thread while it works. Progress shows in two places: the checklist, with items such as "Done: Read 14 open threads", and the working indicator at the bottom of the thread.